**Worked example: state files for a multi-session Claude coding agent**

An agent built on Claude is three sessions into a project with 200 tests. It keeps two files, and each uses the format that suits its content.

Test status is structured information, so it lives in JSON. A structured format makes the schema requirements explicit to Claude. This is `tests.json`, with three entries shown:

```json
{
  "tests": [
    { "id": 1, "name": "authentication_flow", "status": "passing" },
    { "id": 2, "name": "user_management", "status": "failing" },
    { "id": 3, "name": "api_endpoints", "status": "not_started" }
  ],
  "total": 200,
  "passing": 150,
  "failing": 25,
  "not_started": 25
}
```

Each entry in the `tests` array has an `id`, a `name` and a `status`, which is `passing`, `failing` or `not_started`. Four counts summarize the suite.

General progress works well as unstructured text, so `progress.txt` is freeform:

```text
// Progress notes (progress.txt)
Session 3 progress:
- Fixed authentication token validation
- Updated user model to handle edge cases
- Next: investigate user_management test failures (test #2)
- Note: Do not remove tests as this could lead to missing functionality
```

The notes name the session's finished work, the next step and a standing caution. The next step refers to test #2, the entry marked `failing` in the JSON file. The closing note echoes a reminder that belongs in the prompt too: "It is unacceptable to remove or edit tests because this could lead to missing or buggy functionality."

Ask for this bookkeeping directly. The prompt should explicitly tell Claude to keep track of its progress and to focus on incremental work.